**Q: I'd hate for us to run dry without noticing. Does Claude for government warn anyone when the money's nearly gone, and who hears about it?**

It warns you at two points: as the billing account's balance runs low, and again when it runs out and requests are refused. The billing account is the funding pool your organization's self-managed seat tiers draw from. Each time, a spend-alert banner appears on every page of the organization admin portal, and an email goes to your organization's Owners and Primary Owners. There's one exception. An organization that has only Anthropic-managed seat tiers gets neither the banner nor the email, so if that describes you, don't expect either warning.